**The Phase 1 gate header in `oncall-setup`**

The Phase 1 (Mine) gate post of the `oncall-setup` skill, part of Anthropic's oncall-kit, must open with a verifiable header of mechanical self-checks rather than prose. It gives the count of mined incident IDs, which must equal the number of entries in `lessons.md` (the kit's log of resolved incidents) and must include zero holdout or excluded IDs. It has a line reading exactly "Routing conflicts: none" or "Routing conflicts: [list]", since resolving a conflict silently is forbidden. It also shows one sample correlation row with its provenance tag.